Tomás, a game developer, tried exporting his context from another AI service and received a tidy summary that dropped his "never use semicolons" rule. To move memory into Claude, he should send that service the export prompt Anthropic recommends, which Claude's memory import flow displays.

The prompt asks the service to preserve his words verbatim where possible. It covers instructions about how to respond (tone, format, style, "always do X," "never do Y"); personal details such as name, location, job, family and interests; projects, goals and recurring topics; tools, languages and frameworks; preferences and corrections; and any other stored context. It closes with these lines:

```
Do not summarize, group, or omit any entries. After the code block, confirm whether that is the complete set or if any remain.
```

The confirmation tells Tomás whether entries are still missing before he imports them into Claude.